**When is it safe to get rid of the old Claude API key? Federation is configured and tested on our side.**

Two steps remain in the move to Workload Identity Federation, and their order matters. First, unset `ANTHROPIC_API_KEY` in every place that injects it, including CI secrets, the container environment and shell profiles, since any leftover copy outranks federation in the Anthropic SDK. Rerun `ant auth status` inside the workload and confirm that the federation source now wins. Second, once the workload is running on the federated token, delete the key on the Claude Console's API keys page at `platform.claude.com/keys/api-keys`. Deletion comes last, after the command has confirmed the switch.